`files-api-2025-04-14` is the beta header that older PHP code sends when it calls the Claude Files API, the API for uploading files and referencing them in messages by ID. The Files API is now out of beta, so current code in the Anthropic PHP SDK leaves that header off and works through `$client->files`. This header-free path depends on SDK version 0.43.0 or later. Projects that still send the header can be migrated off it.

```php
use Anthropic\Core\FileParam;

$file = $client->files->upload(
    file: FileParam::fromResource(fopen('upload_me.txt', 'r'), contentType: 'text/plain'),
);
```